**Agent Skills classes in Anthropic's Java SDK**

*I want to run Agent Skills from Java and save the file Claude produces. I assumed it's all under the beta package, but which classes do I need?*

Agent Skills are non-beta in the Claude API Java SDK, so send the request through `client.messages()` and leave `client.beta().messages()` out of it. Three types are involved: `ContainerParams`, `SkillParams` and the code execution tool class `CodeExecutionTool20260521`.

Once you hold the id of the output file, fetch it with the files client:

```java
client.files().download(fileId)
```

Check the date suffix on the tool class when you import it. For Agent Skills it is `20260521`, while programmatic tool calling uses `CodeExecutionTool20260120`.